**Q: I store Claude API file IDs in my own database. Can I fetch metadata for a specific batch of them in one request instead of paging through the whole list?**

You can, with the `ids[]` query parameter of List Files (`GET /v1/files`) in the Claude API's beta Files API. It restricts the result set to files whose `id` appears in your list. The list may hold at most 100 entries, counted after duplicates are removed. `ids[]` is mutually exclusive with both `page` and `limit`, so leave those out. The response is always a single page, with `next_page` set to null. IDs that don't resolve to a visible file are silently left out. The `-g` flag below stops curl from interpreting the brackets:

```bash
curl -g "https://api.anthropic.com/v1/files?ids[]=file_011CNha8iCJcU1wXNR6q4V8w" \
    -H 'anthropic-version: 2026-10-21' \
    -H "Authorization: Bearer $ANTHROPIC_API_KEY"
```